**New to plugins here. If I run the install command again on a Claude Code plugin I already have, will it tell me there's a newer version?**

Yes, since Claude Code 2.1.277. When you run `claude plugin install` on a plugin that is already installed, it now says when the marketplace offers a newer version. The message also names the command to use for updating:

```
claude plugin update
```

So a repeat install tells you about the newer version in the marketplace and points you to the update command.